**Adding a packaged skill to your Claude account**

To get a custom skill listed with your skills, start from the skills page: claude.ai/customize/skills/yours on the web, or **Customize** and then **Skills** in the Claude desktop app, where the sidebar may show **Plugins** instead. Select **Add** to open a menu. The entry you want is **Upload skill**, and **Upload plugin** is the one to select when the menu doesn't show it. After adding your file, select the **Upload** button if the page has one. With **Upload skill** on the **Plugins** page, adding the file starts the upload immediately.